**Frequently asked questions about Claude's PDF support**

*What can Claude read inside a PDF?*
You can ask Claude about the text, pictures, charts and tables in any PDF you send it through the Claude API. Developers commonly use this to analyze financial reports along with their charts and tables, to pull key information out of legal documents, to get help translating a document, and to turn document content into structured formats.

*Do I have to pick a special model?*
No. Every active Claude model processes PDFs, including `claude-opus-5-6`, `claude-sonnet-5-6` and `claude-haiku-5-5`.

*Is the feature in beta?*
It is not. PDF support has stable status.

*Are there PDFs that won't work?*
The file has to be a standard PDF with no password and no encryption. A protected or encrypted file falls outside the supported format, so send an unprotected copy.

*Why do vision caveats come up when the input is a document?*
PDF support is built on Claude's vision capabilities, meaning its ability to interpret images. The limitations and considerations that apply to other vision tasks therefore apply to PDFs too, and they are worth reviewing before you depend on answers about a chart or a picture.

*Is PDF support eligible for zero data retention?*
Yes, it is eligible for zero data retention (ZDR). The eligibility carries one qualification: restrictions apply to the models designated as Covered Models.